A platform administrator runs her company's Python Agent SDK agent on Amazon Bedrock with Claude Sonnet 4.6. She keeps flipping the setting that chooses between summarized and hidden reasoning text, and the output never changes.

That setting is the `display` field of `ThinkingConfig`, which takes `"summarized"` or `"omitted"`:

```python
from claude_agent_sdk import ClaudeAgentOptions

options = ClaudeAgentOptions(thinking={"type": "adaptive", "display": "omitted"})
```

Her code is not at fault. On providers such as Amazon Bedrock and Google Cloud's Agent Platform, Claude Code doesn't pass `display` for earlier models it recognizes. Those are Opus 4.6, Sonnet 4.6, Haiku 4.5 and earlier models, and they use their own default. With Sonnet 4.6 on Bedrock, the value she writes in `display` is therefore never sent.